**Q: If a company dominates its market, that's enough for monopolization under the claude-for-legal templates, right? I'm new to antitrust.**

It isn't enough. The claim-chart skill's element templates, in Anthropic's claude-for-legal repository, list four baseline elements for monopolization under Sherman Act § 2, and possession of monopoly power in the relevant market is only the first. The second is willful acquisition or maintenance of that power, which the template describes "as distinct from growth or development as a consequence of a superior product, business acumen, or historic accident." The third is antitrust injury and the fourth is damages. Power gained through a better product would therefore not meet the second element as the template words it. The list is a baseline, and the jurisdiction's pattern instruction or the governing statute controls.